**What happened to Anthropic's Notice on Model Training**

Anyone searching for Anthropic's Notice on Model Training, published with the December 17, 2024 Privacy Policy update, should look for it under a different title. Anthropic revised and renamed it in a set of Privacy Policy changes first dated September 28, 2025 and then rescheduled to October 8, 2025. Since that renaming, the document has been called the Non-User Privacy Policy.